# Questions and answers: proposals before the MCP Tool Annotations Interest Group

**Which SEPs did the group start with?**
SEPs are the proposals through which the Model Context Protocol (MCP) specification changes. The Tool Annotations Interest Group's charter of 2026-04-20 put four of them on the initial discussion agenda:

| SEP | Title | Status on 2026-04-20 |
| - | - | - |
| SEP-1862 | Tool Resolution (preflight checks) | Draft |
| SEP-1913 | Trust and Sensitivity Annotations | Draft |
| SEP-1984 | Comprehensive Tool Annotations | Draft |
| SEP-2417 | Model Preferences for Tools | Draft |

**Is that agenda final?**
No. The list is not exhaustive and is meant to evolve as the group identifies new areas of interest. The charter counted six independent SEPs proposing annotation changes, while the table of active SEPs names four.

**Why discuss them in one group?**
Every one of the six proposals tackled a real problem, yet they were missing a coherent perspective that cuts across them. Supplying that perspective is the reason the group exists.

**What does the group do with a proposal?**
It reviews SEPs that introduce new tool annotations or modify existing ones, and it provides feedback. Topics include trust/sensitivity, agency and model preferences, among others.

**Do other MCP groups share these topics?**
Two groups are named as related. The Security IG has a stake in SEP-1913, since trust and sensitivity annotations span both groups' interests. The Skills Over MCP WG is related because metadata at the skill level may interact with tool annotations for discovery and filtering.